**Where can I see which Claude models my Google Cloud region has, and when they get retired?**

*We call Claude through Claude Models on Google Cloud (Google managed) with the Python `AnthropicVertex` client. I figured I'd query the Models API for regional availability and end-of-life dates. Is that the right approach?*

No. The Models API isn't supported on Claude Models on Google Cloud (Google managed), the offering that Google operates as part of its Agent Platform. Check Google Cloud's "Anthropic Claude models on Agent Platform" page instead:

https://docs.cloud.google.com/gemini-enterprise-agent-platform/models/partner-models/claude

That page covers both of your questions. It shows which Claude models are offered in each region, and it gives their retirement dates. Look there before choosing the `region` value that you pass to `AnthropicVertex`, and again when planning a move off an older model.